**I fetched a token from the Google metadata server for the Claude API, decoded it, and there's no email in it. I only passed an audience. What did I miss?**

You left out `format=full`, which is what makes the token carry the `email` claim. For Workload Identity Federation (WIF) to the Claude API you want that claim, because the federation rule (Anthropic's matcher for incoming tokens) should check both `sub` and `email`. Use both query parameters:

```text
GET http://metadata.google.internal/computeMetadata/v1/instance/service-accounts/default/identity?audience=https://api.anthropic.com&format=full
Metadata-Flavor: Google
```

Check your `audience` value too. It should be the audience you register, or plan to register, on the Anthropic side. Here that is `https://api.anthropic.com`, which appears in the decoded token as `aud` and in the rule as `match.audience`.